**Okay, slightly embarrassing question. I edited my agent's prompt, re-ran `ant apply`, approved the update, and then sat waiting for output. Which flag makes it actually execute?**

You're looking for a session, and no `ant apply` flag provides one. `ant apply` (CLI 1.30.0 or later) creates and updates Claude API resources from files, so your run changed the stored agent definition:

```bash
ant apply agents/summarizer.md
```

To put that agent to work, start a Claude Managed Agents session for it. The step is the same whether the apply created the agent or updated it. If you need to know which agent your file corresponds to, check `claude-lock.json`, the lockfile that records the ID of the resource each file created, such as `agent_011CYm1BLqPXpQRk5khsSXrs`.